**Our platform lead says any request carrying `anthropic-beta` gets rejected until we add a beta permission. Is that right?**

No such permission is needed on Claude Platform on AWS. An IAM action authorizes its route whether or not the request includes the `anthropic-beta` header, and beta variants of a route have no separate action. A role that holds `aws-external-anthropic:CreateFile` can call `POST /v1/files` with the header set, and a role that holds `aws-external-anthropic:CountTokens` can do the same on `POST /v1/messages/count_tokens`. To work out what a beta request needs, look at its method and route, then grant the action mapped to that route. The header adds nothing to the IAM policy.